A team lead who trains new hires wants an AI assistant's replies to draw on material the company has already signed off on. His company keeps that material in Seismic, and he asks how Claude would reach it and on what terms.

The Seismic MCP Connector for Claude addresses both questions, according to its listing in the Claude marketplace. On access, the listing says that the connector "provides secure authentication and scoped access to Seismic." On purpose, it says this access enables Claude "to generate accurate, context-aware responses grounded in approved content and tools." These are the listing's own claims about the connector.

The grounding in approved content is the part that matches his goal. He finds the connector under the name Seismic at https://claude.com/marketplace/plugins/seismic and adds it with "Add to Claude."